**A project that still supports Python 3.9 and calls the Claude API**

A codebase whose manifest says `requires-python = ">=3.9"`, or whose container builds from `python:3.9`, sits below the minimum interpreter for the 1.x releases of Anthropic's Python SDK (`anthropic`). That minimum is Python 3.10. Moving up from the 0.x line therefore means finding every place where 3.9 is named: the package metadata and its trove classifiers, the CI test matrix, tox and nox environment lists, and the base image. Each of those needs to move to 3.10 or later as part of adopting `anthropic` 1.x.